**Why the MCP Inspector stays on loopback out of the box**

The Node backend behind the MCP Inspector web client starts processes on the computer where it runs, so who can reach it is a security matter. Two default settings limit that reach, and each is a boundary to respect when changing the configuration. One concerns origins: only the loopback origins for the Inspector's own port have their requests accepted. The other is the bind address, which is `127.0.0.1` unless it is changed.